**An organization invite link counts as `otp`**

A person who entered Claude through an organization invite link is reported the same way as one who used a sign-in code or an emailed sign-in link: as `otp`. Single sign-on is grouped with Apple, Google, and Microsoft under `fed`. Methods outside these two groups produce no claim at all. In the beta sign-in with Claude feature, the ID token delivers this as a one-item array named `amr`.